**Go dev here. My teammates catch a per-status exception in their Anthropic SDKs. What's my equivalent for refused linked billing requests?**

The Anthropic Go SDK has a single type, `*anthropic.Error`, for every HTTP status. For a refusal in Claude Platform OAuth linked billing (beta), check its `StatusCode`, then call `ErrorCode()`:

```go
var apiErr *anthropic.Error
if errors.As(err, &apiErr) && apiErr.StatusCode == 403 {
    code := apiErr.ErrorCode()
    log.Println(code)
}
```

Your teammates also need two steps, since outside Go each class covers every error with its status. After catching the class, they read `error_code`, which is named `errorCode` in TypeScript, `ErrorCode` in C#, `errorCode()` in Java and `getErrorCode()` in PHP.